**Matching a symptom to a prompt on Claude Opus 5.6**

Tool calls that begin before any plan appears in agentic coding call for a request for progress updates, if users want the plan up front. Text too brief for legal review or similar detailed work, a rare side effect of writing that is more concise than Claude Opus 5.5's, calls for asking for full detail. Higher costs from extra reading with search or document tools call for keeping research focused. All three are differences in Claude Opus 5.6's working style, and introducing the prompts in new conversations leaves earlier turns unedited.